**What does it mean for a system message to "carry content"?**

*New here. I keep hearing that placement rules in the Claude Messages API depend on whether my in-conversation system message has content. If it only adds a tool and has no prose, does it count?*

It counts. On supported models such as Claude Opus 5.6, a `role: "system"` entry in `messages` takes its `content` as a plain string or as content blocks, just as `user` and `assistant` turns do. Holding `text`, `tool_addition`, or `tool_removal` blocks makes it content-carrying. The last two are the blocks for mid-conversation tool changes, which are in beta.

A content-carrying message must directly follow a `user` turn or an `assistant` turn ending in a server tool result, then end `messages` or directly precede an `assistant` turn. Other positions return a 400 error.